An ML engineer at a logistics firm needed extra repetitions to settle a noisy result. Her first instinct was to append them to the `v1` results she already had.

Anthropic's single-agent-loop skill (in the single-agent-loop-kit repository) rules that out: more reps of a task are never added to a variant that has already been compared. A variant is one scored version of the system. The extra reps are run on both sides, the last kept variant and the new one, under new names that pair up:

```text
baseline-rerun-v1
v1-rerun
```

One case is treated differently. When a task has only a harness error, filling it in belongs in the variant the task is part of, and it does not go under a rerun name.